If your product runs its own server, or if you plan to add Linked billing, the choice of client type for signing in with Claude (beta) is settled. A server can prove the app's identity by presenting either a `private_key_jwt` client assertion, which is a signed JWT, or a secret generated in the Claude Console. The type that works this way, and the only one that is eligible for Linked billing, is the confidential client.